# Decision guide: does this file belong in the skill?

Anthropic's skill-creator skill (financial-services repository on GitHub, financial-analysis plugin) says that a skill should contain only essential files that directly support its functionality. A skill here is a folder with a SKILL.md instruction file and optional bundled resources. The questions below apply its rules to a candidate file.

**Will the file be used in the final output?** Place it in `assets/`. That directory is for files used within what Claude produces, and they are not intended to be loaded into context. Templates, images, icons, boilerplate code, fonts and sample documents that get copied or modified all qualify. A PowerPoint template might be stored as `assets/slides.pptx`, a brand image as `assets/logo.png`, a typeface as `assets/font.ttf`, and HTML/React boilerplate as `assets/frontend-template/`. Storing them there keeps output resources apart from documentation and lets Claude use them at no cost of loading them into context.

**Is it documentation that Claude should consult while working?** Make it a reference file and link to it directly from SKILL.md. References stay one level deep, and deep nesting is to be avoided. A reference file longer than 100 lines needs a table of contents at the top, so that Claude can see its full scope when previewing it.

**Does it describe how the skill was made, set up or tested, or is it written for human users?** Leave it out. The guide says not to create files such as these:

- README.md
- INSTALLATION_GUIDE.md
- QUICK_REFERENCE.md
- CHANGELOG.md

That list is not exhaustive. The reasoning is that a skill should hold only the information an AI agent needs to do the job at hand. In the guide's words, "Creating additional documentation files just adds clutter and confusion."